**So I got risk detection going on our self-hosted Claude Managed Agents server, felt great about it, and then silence. I can't tell if the daily review got skipped or the mail got lost. Where do I even start?**

Start with "Risk detection troubleshooting" at https://platform.claude.com/docs/en/managed-agents/self-hosted/risk-detection/troubleshooting. It covers fixes for both cases: a check that didn't run, and an email that didn't arrive.

Some background helps while you read. Email notifies you when a daily check finds new high-risk sessions or pauses an agent, and the server needs a connected mail server to send alerts. Some servers can't run risk detection at all, so check its availability details. To trigger a check immediately, click **Run check** in the console on your server.